Every Friday afternoon Lena, a customer support specialist, owes her manager a short account of how things went. She usually has Claude open already and would like to handle the write-up there, including picking up something half-written.

If her company uses Lattice, the Lattice plugin on the Claude marketplace has three tools whose names concern updates:

- `list-updates-for-employee`
- `get-current-update-draft`
- `save-draft-update`

One name refers to an employee's updates, and two refer to a draft: the current one and saving one. The listing supplies these names and does not describe each tool separately. It does state the purpose behind them: Lattice MCP, the plugin's connection into Claude, brings in performance-management context so that employees can submit updates without leaving the conversation. The three update tools are part of the 20 that the plugin lists in total.